A home-renovation advisor on Claude Sonnet 4.6 has thinking enabled. After it looks up material prices with tools, the homeowner types an ordinary follow-up. The developer wonders whether that plain message will discard earlier reasoning and force the chat to be cached again.

On this model it will not. Previous-turn thinking blocks, which hold the model's earlier reasoning, are preserved by default, so a regular user message (one that is not a tool result) leaves the Claude API messages cache valid.

The same default applies to Claude Fable 5, 5.1 and 5.2, Claude Mythos 5, 5.1 and 5.2, Mythos Preview, Opus 4.5 and later (Claude Opus 5.6 included), Sonnet 4.6 and later, and Claude Haiku 5.5.

The developer needs no special setting. Keep thinking enabled across requests, since toggling it invalidates the messages cache on all models, and return the blocks unchanged.